# Troubleshooting: unexpected root spans and quiet failures in Claude for M365 traces

**Applies to:** custom OpenTelemetry collectors for Claude for Excel, PowerPoint, Word, and Outlook, in Claude Enterprise organizations and in direct-provider deployments on Amazon Bedrock, Google Cloud Vertex AI, Microsoft Foundry, or an LLM gateway. The root span of a user turn is `agent.query`.

**An `agent.subagent_stream` span shows up with its own trace ID.** This span (SpanKind `CLIENT`) records one model request made by the visual check of a slide or document, by a PowerPoint slide worker, or by the check behind Word's `explain_edits` tool. It normally sits under the `agent.tool_execution` span of the tool call that started it. If several tools were running and the add-in could not tell which one sent the request, it becomes a root span.

**A slide worker's request is not under the worker's tool span.** Slide workers build several slides at once through `delegate_slides`, with a Claude account sign-in. Their requests and visual checks attach to the `delegate_slides` span.

**`file.upload` spans have no parent.** Each uploaded file gets a root span by design. Join it to the turn with `session.id` and timestamp. `user.email` helps only with a Claude account or Claude for Government sign-in.

**Attributes are missing on a completed subagent request.** Completion guarantees `model`, `input_tokens`, and `output_tokens`. The presence of `max_tokens`, `cache_read_tokens`, `cache_creation_tokens`, and `stop_reason` varies by tool.

**A subagent request failed without an `exception` event.** That event is added only when a slide's visual check or a slide worker's request fails. Other failures appear as `error.name` plus an error status, so search on those.